`merchant_agent_sdk` is the Python package in `merchant-agent/runtime-agent-sdk` of Anthropic's anthropics/commerce-agents GitHub repository. It runs the merchant agent, which a business's staff use to run the back office, on the Claude Agent SDK. The work is divided: the SDK handles the loop, caching and skill loading, and the package contributes the static prompt, skills, tool contracts and executor that `runtime-messages-api` also uses, along with an approving console. The package README advises choosing it when the host consumes a finished turn and builds on the SDK's loop.